**Q: We have about a dozen policies in `gateway.yaml`. I was planning to move them from `cli` to `code` a few at a time to lower the risk. Any problem with that?**

That plan would stop the Claude apps gateway from starting. A `gateway.yaml` that contains both `code` (the recommended key for a policy's Claude Code settings) and `cli` (the legacy key) fails at boot. The same goes for `settings`, the earlier spelling of `cli`, which the gateway still accepts as an alias, so search your older policies for it as well.

Put every policy's block under one key, in a single edit. The contents don't need rewriting, since both keys take the same settings. Before that edit, confirm that every replica runs Claude Code v2.1.296 or later, because an earlier gateway refuses to start when it sees `code`.